**Code review: a PDF question helper using Claude API citations (Python SDK)**

The submitted function is meant to return an answer from `claude-sonnet-5-5` along with the supporting quotes. The variable `client` is an `anthropic.Anthropic` instance.

```python
def ask_pdf(path, question):
    with open(path) as f:
        data = f.read()
    response = client.messages.create(
        model="claude-sonnet-5-5",
        max_tokens=2048,
        messages=[{"role": "user", "content": [
            {"type": "document",
             "source": {"type": "base64", "media_type": "application/pdf", "data": data},
             "title": "Report"},
            {"type": "text", "text": question},
        ]}],
    )
    first = response.content[0]
    return first.text, [c.cited_text for c in first.citations]
```

**1. The file is not encoded.** The `source` declares base64, yet the code reads the PDF as text. Read bytes and encode them to a string:

```python
with open(path, "rb") as f:
    data = base64.b64encode(f.read()).decode()
```

**2. Citations were never requested.** The switch lives on the document block itself. Add `"citations": {"enabled": True}` beside `"title"`.

**3. Only the first block is read.** With citations on, `content` holds multiple `text` blocks. Claims taken from the document have a `citations` array, while connecting text such as an introduction or heading does not. The first block may be only a lead-in, so loop over everything, concatenate the text and check before reading citations.

**4. Quotes are returned raw.** The `cited_text` of a PDF citation can hold extraction artifacts: `\r\n` line breaks, and `\u0002` where a word was hyphenated, as in "self\u0002improvement". Clean it before display.

The revised ending covers points 3 and 4:

```python
answer, quotes = "", []
for block in response.content:
    if block.type == "text":
        answer += block.text
        if hasattr(block, "citations") and block.citations:
            for c in block.citations:
                quotes.append(" ".join(c.cited_text.replace("\u0002", "").split()))
return answer, quotes
```